A freelance data journalist is building a scraper with Claude Code. One shell command, which put the email address from his git configuration next to a word announcing who the client was, got refused without any question on screen, and he wants to know why.

The refusal came from the built-in `privacy` mod, a plugin that ships inside Claude Code with its behaviour in a hooks module. It refuses a shell, file, web fetch or MCP call that holds the signed-in account's email address, or git's, beside a word that declares who is calling. It does this with no prompt, so that the address does not go out as a client's identity. The mod has a second rule for plugin authors: it refuses a `user`-tier plugin's own call to `$.session.identity()`. The code is in `mods/privacy` in the anthropics/claude-code repository.